A consultant reviewing preview images of a deck that Claude generated sees a headline spilling out of its box. When she opens the file in PowerPoint on her laptop, the headline fits.

The pptx skill in Anthropic's anthropics/skills repository warns about this mismatch. Font names written into a .pptx file are rendered by the user's PowerPoint, not by the environment where the deck was built. The skill's visual QA, its check of rendered slide images, runs through LibreOffice, which substitutes fonts it does not have. Some substitutes have different widths from the originals.

The error can run either way: the preview can show overflow that the real deck lacks, or a fit that the real deck lacks. To keep QA trustworthy, the skill directs Claude to safe fonts such as Arial or Calibri wherever fit matters.